To check whether spans are reaching an Anthropic OpenTelemetry destination, look at three values. A null `last_success_at` means no delivery has succeeded so far; otherwise it gives the time of the most recent success. A null `last_error` means no delivery has failed yet, and `last_error_at` is likewise null until the first failure, after which the two give the failure's message and time. All three are under `delivery_health.traces` in the `anthropic_telemetry_destination` data source of Anthropic's Terraform provider.